**Tracing who took over a Claude Security scan project**

A scan project in Claude Security can be handed over to a member of the organization. The Claude Compliance API logs the handover in the feed served by `GET /v1/compliance/activities`. The record always names the person who now owns the project in `new_owner_id` (a "user_..." ID) and the project in `scan_project_id` (an "spj_..." ID), alongside `actor` and `workspace_id`. Look for the type `claude_security_scan_project_ownership_transferred`, whose object is `ClaudeSecurityScanProjectOwnershipTransferred`.